**Q: New to this. Is there a quick way to get Claude to tell me how my business is doing overall, without opening five different apps?**

Try `business-pulse`, one of the skills (task-specific instruction sets) in the Small Business plugin for Claude. It produces a single page covering your cash, sales trend, pipeline, this week's calendar, and the one thing that most needs your attention. It draws on all connectors, which are the links between Claude and the tools you use.

To get the plugin, on a Pro, Max, Ultra, Team, or Enterprise plan, select Customize in the left sidebar, then Plugins, open Discover, select Small Business, then Add, and connect your tools when asked.